**Marketplace tiers in Claude Code**

Official, community, and third-party are the three tiers of Claude Code plugin marketplaces, the catalogs that plugins are installed from. A marketplace's name decides its tier. Official marketplaces use one of Anthropic's official names, including `claude-plugins-official` and `claude-code-plugins`. Community marketplaces use one of Anthropic's community names, such as `claude-community`. Every other marketplace is third-party. For marketplaces sourced from `github.com/anthropics/` repositories, Claude Code accepts the official and community names.